Botreeve is a plugin in the Claude plugin marketplace, where its listing appears at claude.com/marketplace/plugins/botreeve. Its job is to bring botreeve into Claude, and the listing sums this up with the phrase "botreeve in Claude". The connection between the two runs through the botreeve MCP connector, which is the route Claude uses when it takes part in a botreeve group as a bot.